**Where to start accepting the Platform Zero Data Retention terms: Claude API or Amazon Bedrock**

Companies that use Amazon Bedrock begin the acceptance of the Platform Zero Data Retention terms in AWS. Otherwise, for an organization on the Claude API, the path is a direct sign-in followed by picking the organization. The step belongs to an admin of the organization that creates user profiles. The address for that direct sign-in is https://portal.anthropic.com/programs/platform-terms, which opens Anthropic's Verification Portal.